A mobile developer at a fitness company maintains an app whose workout videos run in a player chosen years ago. Management now wants playback tracked with Bitmovin's analytics, and he wonders whether his existing player and platform rule that out.

According to its description, the `bitmovin-observability-collector-integration` skill in the Bitmovin plugin for Claude integrates the Bitmovin Observability (Analytics) collector into any video player on any platform. The collector is the piece a developer adds to a player to get Bitmovin tracking. The skill is meant for use whenever a developer wants to add Bitmovin Analytics / Observability tracking, which is his task exactly. Since the stated scope is any player and any platform, his older player in a mobile app falls within what the skill is described as handling.